A craft brewery's recipe planner checks hop inventory, then yeast stock, then tank availability, one tool call at a time, using `claude-sonnet-4-6` with thinking on the Claude API. The tool results are a line or two each, yet the billed input for the last request is larger than the prompt and those results explain.

The extra input is Claude's own earlier reasoning. All these requests belong to one assistant turn, and thinking from previous requests of that turn remains in the context and is billed as input on later ones. This holds on every model. An accurate estimate for the third request therefore includes any thinking from the first two.

Deleting the blocks is a poor fix: editing, reordering or dropping some blocks of a run returns a 400 error, and dropping all of them loses the reasoning. With prompt caching, thinking blocks are cached with the tool results that follow.